**Worked example: one eval, four follow-up workflows**

A team runs a Claude-powered invoice extractor and uses `/claude-api build-eval` to build an eval for a flow named `invoice-extract`. They have a full baseline run and a score. Their stated reason for the eval was an upcoming move to a newer model, which they haven't started.

That reason settles the immediate next step: `/claude-api migrate`, the workflow that moves a Claude app to a newer model. They first commit the eval, so it can be rerun once the model changes.

Some weeks after the move, a second engineer picks up the project on a fresh checkout. She wants to view results, but `report.html` wasn't committed, and the lite report builder belongs to the claude-api skill, so the repo has no copy. She runs a `/claude-api` command (any of them works), which extracts `shared/evals/report/build-report-lite.mjs`, and then builds the page. Here `<base directory>` is the skill's base directory, shown when the skill loads:

```bash
node "<base directory>/shared/evals/report/build-report-lite.mjs" .claude/hillclimb/invoice-extract/
```

Three requests then reach her over the following months, and each maps to its own command:

- The product lead wants a higher eval score. She turns to `/claude-api hillclimb`, which hill-climbs on the existing eval.
- The monthly bill draws attention. `/claude-api cost-optimize` fits, since its job is lowering spend while quality holds.
- Users report long waits. For shorter response time at steady quality, she runs `/claude-api latency-optimize`.